**Ticket says "support Claude API `2026-10-21`." What's the lowest Python package version that gets me there?**

Version 2.0.0 of `anthropic`, the Anthropic Python SDK. It is the first release to use Claude API version `2026-10-21`, and releases before 2.0.0 do not use it. The reason is that the SDK ties the API version to its own major version: your requests use whichever API version was current when that major version came out. To see where the project stands, run this in the environment the app uses:

```python
import anthropic

print(anthropic.__version__)
```

A number below 2.0.0 means the ticket requires a major upgrade. The guide "Migrating to API version 2026-10-21" explains how to upgrade.